**The one-breakpoint default for Claude prompt caching**

A single cache breakpoint is enough for most prompts sent to the Claude Messages API. The breakpoint is a `cache_control` marker on a content block, and the cache write happens at that marked block and nowhere else. Setting it on the last block that is identical across requests creates one entry covering the static content, and every subsequent request reads that same entry. Blocks that change per request should come after the marker.